**Timeline: How a Playbook Forms and Changes in the Commercial Counsel Plugin**

The Commercial Counsel plugin (`commercial-legal`), part of Anthropic's claude-for-legal GitHub repository, is built around a team practice profile so that it follows the team's own playbook of contract positions, not a generic one. The playbook develops in stages.

**First use.** The plugin holds a conversational cold-start interview of about ten minutes, started with `/commercial-legal:cold-start-interview`. Its questions concern playbook positions, escalation rules and the team's pain points. It then requests 5-10 recent signed agreements to observe those positions in practice. A larger sample helps, and 20 agreements give a clearer pattern. The interview writes the practice profile.

**Everyday work.** The plugin supports in-house commercial contracts workflows: vendor agreement review, NDA triage, SaaS subscription review, renewal tracking, escalation routing and business-stakeholder summaries.

**Each Monday, by default.** A scheduled agent called deal-debrief runs weekly. It checks recently signed agreements for deviations from the playbook and prompts the attorney to log context while memory is fresh.

**After each deal-debrief.** A second agent, playbook-monitor, runs next. It is data-triggered and watches the deviation log. When a clause has been overridden 5+ times in a rolling 12-month window, it proposes a playbook update.

**When proposals are pending.** A user steps through the monitor agent's pending playbook update proposals with an interactive command:

```
/commercial-legal:review-proposals
```

**Later on.** The cold-start interview can be repeated, since the command that runs it the first time also re-runs it.